**Q: Writing team guidelines for our `claude-opus-5-6` agent. My draft says "on any empty reply, send 'Please continue'." Good rule?**

It's too broad. Anthropic gives three best practices for empty `end_turn` responses from the Claude Messages API:

1. Never add text blocks immediately after tool results.
2. Don't retry an empty response without modification.
3. Use a continuation prompt only as a last resort, when those fixes haven't resolved the issue.

When you do need the prompt, it goes in a new user message. In Python:

```python
messages.append({"role": "user", "content": "Please continue"})
```

Your guidelines also need an exception. If you use async tools and a tool call is still running, don't send the continuation prompt; the async tools procedure for empty responses applies then.